Structured outputs accept two Haiku models and four Sonnet models. The feature, stable on Claude Platform, makes a response follow a JSON schema that the developer sends with the request.

Haiku:
- `claude-haiku-5-5`
- `claude-haiku-4-5-20251001`

Sonnet:
- `claude-sonnet-4-6`
- `claude-sonnet-5`
- `claude-sonnet-5-5`
- `claude-sonnet-5-6`

Any of these six IDs can be used to turn unstructured text into fields that code can read.